An answer from Claude that cites many web pages returns a quoted snippet, a page name and a link for each citation, yet that text is not counted as token usage on either the input or the output side. The exemption covers three fields of the `web_search_result_location` citations that the web search tool produces on the Messages API: `cited_text`, `title` and `url`. The searches themselves are a separate matter, charged in addition to token usage.